**New and existing threads after a connector is added**

New Claude Tag threads pick up a newly added connector, such as Vercel, on their own, in channels where that connector is on. Existing threads work differently: a user there needs to ask Claude to use the service by name. For the Vercel connector, that means mentioning Vercel in the request to `@Claude`.